**"A dozen or so" in the guest-count field**

Two developers at a catering company are arguing over a failed booking. The assistant asked a customer how many guests were coming, the customer typed "a dozen or so," and the order broke. Tomás, who builds the chat app, says checking answers is the backend's job. Aiko, who builds the backend, says it is his.

Their question uses form mode elicitation in the Model Context Protocol (MCP), where a server requests structured data from the user and supplies a JSON schema describing valid responses. The 2026-07-28 MCP specification gives each of them a task. Clients SHOULD validate all responses against the provided schema, and servers SHOULD validate that received data matches the requested schema.

Tomás's MCP client should therefore check the answer against the schema, and Aiko's MCP server should check what arrives against the schema it requested.